"{YourAgentName} Powered by Claude" is the allowed form for partners whose agent already has a name. In the Claude Managed Agents (beta) branding guidelines, the placeholder stands for that existing name, so an agent called Harbor would appear as "Harbor Powered by Claude". The other allowed forms are "Claude Agent" and, within a menu labeled "Agents", "Claude". Referencing Claude remains optional for partners.